The async tools message pattern with a `wait` call on the Messages API has five messages, shown for a request with `"model": "claude-opus-5-6"` and `"max_tokens": 16000`:

1. `user`: the task.
2. `assistant`: a `tool_use` block for the slow tool.
3. `user`: a `tool_result` with `status: "running"`.
4. `assistant`: text plus a `tool_use` block for `wait`.
5. `user`: `tool_result` blocks for `wait` and for the slow call.

The request also declares the slow custom tool and the wait tool in `tools`. Async tools need Claude Opus 4.8 or a newer model.